Aravind Putrevu, Developer Relations Lead at the code review company CodeRabbit, commented on how Claude reads code in Anthropic's case study of his company. In his words, "Claude demonstrates an exceptional ability to grasp not just syntax, but underlying architectural patterns and implementation nuances." The remark appears in the account of why CodeRabbit chose Claude after it had evaluated multiple AI models.